An assistant principal overhears teachers in the staff room talking about "the four Ds" and "running a 4D workflow." He is due to lead a discussion on AI use next week and does not want to guess what the letters stand for.

The term comes from AI Fluency for K-12 Educators, a course on Claude Academy. The four Ds are competencies named Delegation, Description, Discernment, and Diligence. Educators in the course practice each of the four separately and then put them together on a real task from their own work, and that combined run is the 4D workflow. To see all four at work on a teaching task, he can watch the video in the course's lesson "Tying it all together," which walks through the complete workflow end to end.